**I've been handed a ticket that just says "build the Inference hooks integration." What am I building, exactly?**

You're building the AI security server: an HTTPS service that Anthropic calls so your Claude Enterprise organization can allow or deny governed requests before inference runs. The work has four areas:

- **Request and verdict schemas:** what Anthropic sends, including the conversation transcript, and the `allow` or `deny` verdict you return, with a `deny_reason` field for denials.
- **Signature verification:** requests are signed per the Standard Webhooks specification once your organization generates its signing secret.
- **Operational semantics:** how the exchange behaves at run time. Your server must answer within the configured verdict timeout, 5 seconds by default.
- **Integration patterns:** ways to structure the server.

Configuration is separate and needs an Owner or Primary owner.